**Q: Our config still sets `CLAUDE_SUBAGENT_BG_SHELL_MAX_MS` to limit background commands that subagents start. That still caps them, doesn't it?**

Not on current versions. The variable was removed in Claude Code v2.1.260 and is now a no-op, so on v2.1.260 or later, setting it changes nothing.

Before that release, `CLAUDE_SUBAGENT_BG_SHELL_MAX_MS` capped how long a background shell command started by a subagent could keep running. The value was given in milliseconds, and the default was 60 minutes.

If every machine reading your configuration runs v2.1.260 or later, you can delete the line, since it no longer has an effect. Don't count on it as a time limit for those commands; Claude Code's background command lifetime rules are what to check instead.